**Seat tiers that the Group mappings page refuses**

The Group mappings page in the Claude for Government Admin Console was changed in release 2026.11.03.1, as a breaking change, to refuse two kinds of seat tier: one that allows no models and one with a $0 spend limit. The reason given was that the group's members could not have used Claude for Government. A mapping that already pointed at such a seat tier stayed in place.